The authentication history page in the Claude Console (`platform.claude.com/keys/workload-identity?tab=history`) shows why Anthropic denied a Workload Identity Federation exchange, the step in which a workload trades an identity provider's token for an Anthropic access token. The page matters because a failed exchange of a Microsoft Entra token returns only an opaque `401` `authentication_error` whose message is `Authentication failed`. After reading the deny reason there, decode the Entra-issued token and inspect its claims.